`content-calendar.md` is the working record that the social-content-engine skill in Anthropic's Small Business plugin keeps in the working folder. A `Home:` line at the top of the file records where the owner views the calendar, using one of three values:

```
artifact
notion: <page name or link>
trello: <board name>
```

The default is `artifact`. On every run the skill has Claude read this line first and update that home, never a second one. A file with no `Home:` line is treated as having the artifact as its home.